The `/claim-chart` skill in Anthropic's claude-for-legal `litigation-legal` plugin states that it does not substitute for expert analysis. It names source code review, teardowns, technical experts and damages experts as separate work products. The patent claim chart or civil element chart routes to that work and does not replace it.